**Which value goes in the URL when switching off a key**

Tobias is writing an internal admin script for a logistics company. He has a key called "Developer Key" that he wants to switch off, and he is unsure whether the request should identify it by name or by something else.

The Disable API Key endpoint, a beta organization endpoint of the Claude API, identifies the key by its ID. The method and route are:

```
POST /v1/organizations/api_keys/{api_key_id}/disable
```

The only path parameter, `api_key_id`, is a string that holds the ID of the API key to turn off. An ID looks like `apikey_01BcDeFgHjKmNpQrStUvWxYz`, so Tobias's script posts to:

```
https://api.anthropic.com/v1/organizations/api_keys/apikey_01BcDeFgHjKmNpQrStUvWxYz/disable
```

The key then stays off until it is enabled again. "Developer Key" is the key's `name`, a separate field that comes back in the response.